`id`, `created_at`, `updated_at` and `archived_at` are the four read-only attributes of `anthropic_beta_environment`, the Environment resource in the Anthropic Terraform provider. All four are strings. The `id` is the environment identifier and has the form 'env_...'. The other three are RFC 3339 timestamps recording when the environment was created, last updated and archived. For an environment that has not been archived, `archived_at` is null.